**Q: canva-creator: success criteria for an autofill job, and retry policy?**

In the canva-creator skill from Anthropic's small-business plugin, a Canva autofill job (the request that fills a template to make a candidate design) counts as successful when `GET /autofills/{job_id}` returns `status == "success"` and `result.design.id` is present. Errors are handled per design.

On `JOB_FAILED`, the skill has Claude read `job.error.message`, fix the field values or asset IDs, and retry once. On the first `RATE_LIMIT_EXCEEDED` of the session, Claude waits 60 seconds and retries that one candidate once, which is meant to handle transient spikes. The wait-and-retry applies to the first hit only; a second one in the same session stops generation.